# Worked example: tracing a Slack channel's `model` setting

An administrator wants to know which settings level supplies the `model` value in one Claude Tag channel. The Anthropic Terraform provider, in public beta, exposes this through the `anthropic_beta_claude_tag_slack_channels` data source.

```hcl
data "anthropic_beta_claude_tag_slack_channels" "example" {
  slack_workspace_id = "T0123ABCD"
  slack_channel_id   = "C0456EFGH"
  include_inherited  = true
}

output "model_source" {
  value = data.anthropic_beta_claude_tag_slack_channels.example.items[*].sources.model
}
```

Both identifier arguments take Slack's own identifiers. With `include_inherited = true`, `settings` shows what applies in the channel once higher levels are counted, and each member of `sources` names the level a value comes from.

The output reads `items.sources.model`, a read-only object reporting the origin of the channel's `model` value. It nests six attributes: `slack_channel`, `slack_parent_channel`, `slack_grid_channel`, `slack_workspace`, `slack_default` and `default`.

Two of these need care when reading the result.

**Parent channel.** `slack_parent_channel` contains one read-only string, `slack_channel_id`. Although it has the same name as the argument in the configuration above, it is a different kind of value: the parent channel's identifier, beginning with `slch_`. The level has this same shape under `items.sources.reply_mode` and `items.sources.instructions`.

**Grid channel.** `slack_grid_channel` wraps its values in a read-only `slack` object, which holds Slack's own identifiers for the channel under that other workspace. Its `channel_id` begins with `C` or `G`, as in `C0456EFGH`, and its `workspace_id` begins with `T`, as in `T0123ABCD`. The full path to the first is `items.sources.model.slack_grid_channel.slack.channel_id`. Replacing `model` with `reply_mode` gives the matching path for that setting.